**Q: Our Ruby app calls the Claude Messages API, and a teammate's Go service does too. We want a house style rule in force from the very first reply. Which field holds it in each SDK?**

A: Put it in the request's top-level system field. The place for a system instruction depends on when it should begin to apply, and a rule that covers the conversation from turn one belongs at the top level, outside `messages`. The spelling varies by SDK: Ruby uses `system_`, Go and C# use `System`, and the API field itself is `system`. In Python it looks like this:

```python
message = anthropic.Anthropic().messages.create(
    model="claude-opus-5-6",
    max_tokens=1024,
    system="Write in British English.",
    messages=[{"role": "user", "content": "Describe our new paint range."}],
)
```

An instruction that should start partway through a conversation goes elsewhere: on supported models, in a message with `"role": "system"`.